A connected service that accepts sign-ins from Claude needs a way to verify that Claude vouched for the user and that the user currently belongs to the organization. It does this by checking a signed assertion that Claude sends under the organization's own unique issuer URL, which must be on the service's list of trusted issuers. This mechanism is Claude-issued auth, currently in beta. It is one of the two identity sources that a connector can use under Enterprise-managed auth on Team and Enterprise plans.